A customer-run agent proxy obtains short-lived proxy tokens by trading in an agent proxy key, which has no power to register runners in a Claude Code self-hosted runner pool. Joining the pool takes a registration key instead. The Claude Compliance API notes when each is minted without storing the key. In `GET /v1/compliance/activities`, the proxy key's entry is `claude_code_runner_pool_proxy_key_minted` and the registration key's is `claude_code_runner_pool_secret_minted`.